A connector's status in claude.ai reports whether OAuth sign-in works for an MCP server that Claude reaches through a Claude Enterprise MCP tunnel. The connector is the entry that an Owner adds for the server, using the server's tunnel hostname plus its path as the URL. A member connects it, signs in at the authorization server (the organization's identity provider), and approves access. If the OAuth setup is correct, the connector then shows as connected. The status appears after both steps, the sign-in and the approval.